**Self-test with answers: GitHub resources in Claude Managed Agents (beta)**

**Exercise 1.** Write the Python `resources` value that mounts `org/frontend` and `org/backend` in one session, each in its own directory.

*Answer.* Use two `github_repository` entries, each with a URL, mount directory and token of its own:

```python
resources = [
    {
        "type": "github_repository",
        "url": "https://github.com/org/frontend",
        "mount_path": "/workspace/frontend",
        "authorization_token": "ghp_your_github_token",
    },
    {
        "type": "github_repository",
        "url": "https://github.com/org/backend",
        "mount_path": "/workspace/backend",
        "authorization_token": "ghp_your_github_token",
    },
]
```

**Exercise 2.** A service discarded the response from session creation. Which value does it lack for updating a mounted repository, and where else can it be found?

*Answer.* It lacks the resource's `id` (`ID` in Go and C#), a string such as `sesrsc_01ABC...`. Besides the creation response, `GET /v1/sessions/{session_id}/resources` returns it.

**Exercise 3.** Name the client for each way of calling that endpoint.

- `ant beta:sessions:resources list` is the CLI command.
- `$client->beta->sessions->resources->list()` is PHP.
- `client.beta.sessions.resources.list()` is shared by Ruby, TypeScript and Python.
- `client.beta().sessions().resources().list()` belongs to Rust and Java.
- `client.Beta.Sessions.Resources.List()` is the C# and Go form.

**Exercise 4.** True or false: GitHub access in Managed Agents is eligible for zero data retention (ZDR).

*Answer.* False for `/v1/agents`, `/v1/sessions` and `/v1/environments`, apart from self-hosted Managed Agents under Legacy ZDR. Sessions hold state, and a transcript persists until it is deleted by the developer.

**Exercise 5.** True or false: HIPAA eligibility varies among Managed Agents sub-features.

*Answer.* False. None of the sub-features is HIPAA eligible, GitHub access among them.